A lead developer at a scientific software firm has a backlog of small ideas, and each takes an afternoon to prototype. Before asking for a budget for an AI coding tool, she wants to know what speedup a comparable company has reported, and under what conditions.

Schrödinger has described its experience with Claude Code, Anthropic's coding tool, calling it "a powerful accelerator." According to Schrödinger, Claude Code lets it turn ideas into working code in minutes instead of hours, which enables it to move up to 10x faster. Two qualifiers belong in her request. The minutes-instead-of-hours claim applies to "the projects where it fits best," and the 10x figure is an upper bound reached "in some cases." Schrödinger adds that it hopes to further transform how it builds and customizes its software as it keeps working with Claude.